An HR systems specialist wants each new hire placed automatically into the right chat grouping in Zoom and removed again after a transfer. She has to pick a permission for that automation.

These groupings are Zoom Team Chat Groups, called IM directory groups in the API names. The Zoom plugin for Claude (`anthropics/knowledge-work-plugins` repository) lists three classic OAuth scopes, or named app permissions, for them. `imgroup:read:admin` covers listing IM directory groups, retrieving one and listing its members. `imgroup:write:admin` covers those three and adds creating, updating and deleting groups, plus adding and deleting members, for eight APIs in total. `imgroup:master` lists the same eight APIs for a sub account's groups.

Her automation adds and deletes members, so the read scope is too narrow and `imgroup:write:admin` fits. For a sub account's groups she would use `imgroup:master`.